**I gave my Claude Code session an additional working directory. Is it protected from rm the same way as the main one?**

Only partly. Claude Code treats your main working directory and its parents as critical paths, the directories it guards against `rm` and `rmdir`. Additional working directories and their parents count as critical only when the removal is a glob under one of them. Compare these two commands, where `<dir>` is an additional working directory:

```bash
rm -rf <dir>/*
rm -rf <dir>
```

The first empties the directory through a glob, and Claude Code treats it as a critical-path removal. The second removes the directory itself and doesn't trigger this check.